**`--set setup.force=true` and the three Helm cases**

`--set setup.force=true`, placed after `-f values.yaml`, makes setup run on a Helm install of a Claude Enterprise MCP tunnel that uses your own certificate authority (CA). It belongs to the general case, where the release stays installed and you apply the change. Two failures are handled differently. After a failed upgrade, keep the release and repeat the same `helm upgrade`. When only a failed revision 1 exists, uninstall (the `mcp-tunnel` Secret survives) and install the chart again:

```bash
helm history mcp-tunnel -n mcp-tunnel
helm uninstall mcp-tunnel -n mcp-tunnel
```

Swap in your install name if different. Research preview tunnels need release 3.0.0 or later.